Priya runs events for a small design studio. Whenever she asks Claude in Slack to plan around her week, she first opens her calendar in another window and pastes her meetings into the thread by hand.

Personal connectors in Claude Tag remove that step. They are the tools a person adds to their own claude.ai account, such as a calendar or email. When a task Priya asks for in a Slack channel needs one of her own tools, Claude can offer to use her connector for it.

She adds her calendar as a connector on her claude.ai account and then posts her request in the channel. Claude asks her before it starts using the connector, and it reaches only what her account can reach. Personal connectors in channels are on for every organization on the Team plan.